# Log triage: two patterns in Claude Sonnet 5.5 agent runs

When reviewing transcripts from a coding agent on Claude Sonnet 5.5, sort the problem runs by how they end.

## The run ends with "unknown tool" or "unexpected parameter"

Compare the call with the declared tools. Now and then Claude Sonnet 5.5 uses the right name in the wrong letter case, such as `bash` where `Bash` was declared, or labels a known parameter slightly differently. A harness (the code that executes tool calls) that aborts on this turns a small slip into a lost run. Change it to do one of the following:

1. Execute the call if only one declared tool could be meant, ignoring the case mismatch.
2. Reply with a `tool_result` marked `is_error: true` and put the exact expected name in its text, for example "No tool named bash. The tool is named Bash." The model usually sends a corrected call on the following turn.

## The run ends with "done" but shows no test or build output

Check the effort level, the control for how much the model thinks. Claude Sonnet 5.5 generally verifies agentic coding work before reporting completion, but at `low` it sometimes declares a change finished without running a check that exercises it. One example is bypassing the project's tests because its dependencies aren't installed.

The fix belongs in the system prompt. Add a paragraph requiring a real check, such as the tests, type-checker, or build, before any change is reported done. At `low` effort that addition makes skipped or superficial checks rare. It leaves task quality without measurable change and raises the cost per task only slightly.